Speculative pre-warming means sending `max_tokens: 0` requests for many distinct prompt prefixes on the chance that real Claude API traffic will use them. It is best skipped. Prompt caching matches on exact prefixes, so every distinct one needs its own entry, and each entry is a ~1.25× cache write. Summed across many prefixes, those charges can exceed the value of the latency saved.